**Q: I heard Anthropic once admitted that Claude 2.1 couldn't really remember things across its long context. Is that what they said?**

That is not what Anthropic reported. In the article "Long context prompting for Claude 2.1," published on December 6, 2023, Anthropic said that Claude 2.1 recalled information very well across its 200,000-token context window. The problem it described was reluctance. Claude 2.1 could hesitate to answer a question based on a single sentence in a document, especially when that sentence had been injected or was out of place. Anthropic also reported that a minor edit to the prompt removed this reluctance and produced excellent performance on those tasks.